**`error.details.error_code` on Remove RBAC Group Member**

`error.details.error_code` is the response body field that holds the endpoint-specific error code when a call to the Claude API's beta Remove RBAC Group Member endpoint fails. The listed values are `rbac_group_grants_owner_access` (HTTP 400), `rbac_group_owner_access_unconfirmed` (HTTP 400) and `sandbox_egress_restricted` (HTTP 403). Like any method, the endpoint can also return the general Claude API HTTP errors. It removes a User from an RBAC Group, is available to Claude Enterprise organizations only, and cannot modify groups provisioned by an identity provider (source type `"scim"`).